# Pull Request: Choose the Claude Service Tier per Caller (Python SDK)

**Problem.** Our internal reporting script shares a Messages API helper with the customer-facing app. Both call Claude Opus 4.8, for which we hold an existing Priority Tier commitment (prioritized capacity that only commitment holders have). The helper never set `service_tier`, so every call took the default and the script could consume capacity meant for customers.

**Change.**

```python
client = anthropic.Anthropic()

def ask(prompt, customer_facing):
    message = client.messages.create(
        model="claude-opus-4-8",
        max_tokens=1024,
        messages=[{"role": "user", "content": prompt}],
        service_tier="auto" if customer_facing else "standard_only",
    )
    print(message.usage.service_tier)
    return message
```

**Why these values.** The `service_tier` parameter controls which tiers a request is allowed to use, and it accepts two strings:

- `"auto"` is the default. It takes Priority Tier capacity when that is available and falls back to our other capacity when it is not. Customer calls keep this behavior, now stated explicitly.
- `"standard_only"` restricts the request to standard tier capacity. Reporting calls use it so that the commitment stays untouched.

**How to verify.** The request parameter sets what is permitted, and the response reports what happened. `message.usage.service_tier` holds the assigned tier, so a customer call that Priority Tier served prints `priority`. A customer call may also land on standard tier through the fallback, which is expected behavior and not a bug in the helper.

**Caveat.** Service tiers are marked legacy, so this change keeps the tier choice on a single line of the helper.